**Comparing External Storage by Cloud and by Origin**

In the Anthropic Terraform provider, `anthropic_beta_external_storage` describes a bucket in an organization's own cloud account that receives inference data. Its behavior varies with the cloud that hosts the bucket and with how the storage entered Terraform.

**AWS and Google Cloud.** An AWS bucket is described by `provider_config.aws`, which takes three values: `account_id`, the 12-digit ID of the owning AWS account; `bucket_name`, written without `s3://` as 3 to 63 lower-case letters, digits and hyphens that start and end with a letter or digit; and `region`, the bucket's AWS region. Activation, the step in which Anthropic checks the bucket, fails for a region where Anthropic can't use buckets. A Google Cloud Storage bucket carries a timing condition: access takes 10 minutes to work after it is granted, and the check needs that access.

**Two forms of ID.** The read-only `id` is the External Storage ID and starts with `estrg_`. Through Claude Platform on AWS, storage whose `provider_config.type` is `aws` is identified by its bucket ARN instead, `arn:<partition>:s3:::<bucket_name>`, in which `<partition>` is the partition of the bucket's region.

**Created and imported storage.** Terraform activates storage as part of creating it. Storage that Terraform imports is not activated by Terraform.

**The template version.** The read-only `setup_template_version` records the version of Anthropic's setup template whose IAM role names the storage was found to use at activation. Its value is null when no version was recorded, which is the case for storage not yet activated or not on S3.